After a compaction (a summary replacing earlier messages), the model's tools can revert to the original `tools` list, undoing additions and removals made earlier in an Anthropic Python SDK tool runner run with the `inline-tools-2026-09-15` beta. It is rare, and the runner won't notice it. The fix is to repeat the relevant `runner.add_tools()` or `runner.remove_tools()` call once that compaction has happened. The cause is a compaction response returned without `tool_changes` although the summarized messages added or removed tools.